Naming and cataloging are two practices for organizing Agent Skills at enterprise scale on Claude Platform. Naming means applying conventions that stay consistent across the whole organization. Cataloging means maintaining an internal registry that records five fields for each Skill: Purpose, Owner, Version, Dependencies and Evaluation status. The organization maintains this registry itself.